**Timeline: The Order of Events When a Windows App Joins a Zoom Video SDK Session**

The video-sdk/windows skill in the partner-built Zoom plugin, kept in Anthropic's knowledge-work-plugins GitHub repository, gives several timing rules for the Zoom Video SDK for Windows, a C++ library for custom video applications. Placed in sequence, they describe what an app should do at each stage of a session.

**Throughout the session: run a Windows message loop.** The SDK delivers its callbacks through the Windows message pump, so the skill calls the loop mandatory. An app that lacks one has its callbacks queued, and they never fire. The later stages rely on callbacks and therefore on this loop.

**During join: hold audio back.** The skill says to set this option while joining:

```cpp
audioOption.connect = false;
```

**When `onSessionJoin` fires: start audio.** This callback is where the app calls `startAudio()`.

**When `onUserJoin` fires: do not subscribe to video yet.** A participant's video may not be ready at the moment that participant joins.

**When `onUserVideoStatusChanged` fires: subscribe.** The skill says to wait for this status change callback before subscribing to the user's video, and it gives the same advice as the fix when a video subscription returns error 2.

The subscription step is needed because helpers control only the local user's own streams. The following call turns on your camera:

```cpp
videoHelper->startVideo();
```

Seeing other participants requires subscribing to their Canvas or Pipe, the SDK's two ways of delivering video.